**Q: My guess is that a big pharma company would hand AI tools to its engineers before everyone else. Is that how Bristol Myers Squibb did it with Claude?**

Yes. Bristol Myers Squibb (BMS) first rolled out Claude Code to its global developers and data scientists, a group that Anthropic's case study put at more than 3,000 people. The reported benefit was that these teams no longer had to build and maintain their own orchestration and agent infrastructure, and could focus on building new products instead. The wider rollout followed: as Claude Code was adopted, BMS expanded it and planned to bring Claude Cowork to all 30,000+ employees.